**Message threads aren't ZDR eligible, so I take it the conversations get written to disk and kept indefinitely?**

The first half is right and the conclusion is wrong. Message threads, the Claude Messages API beta enabled by the `thread` field and the header `message-threads-2026-08-12`, are not eligible for ZDR (zero data retention). Even so, the API holds a thread only in memory, encrypted under a server-managed key, and never writes it to durable storage. It deletes the thread no more than 1 hour after its last use.

The ineligibility is limited to this feature. Using message threads doesn't affect your use of other ZDR eligible features.